# Design note: what the mcpdo daemon token protects

The experimental `mcpdo` client in `@modelcontextprotocol/inspector` keeps MCP connections in a local background daemon called `mcpdod`. A token guards the channel between the two, and its scope is narrow.

**Where the token comes from.** `MCP_INSPECTOR_DAEMON_TOKEN` holds the IPC token that `mcpdo` presents to the daemon or uses to start it. If the variable is unset, whichever `mcpdo` command launches the daemon generates a token, and the daemon publishes it to `mcpdod.token`.

**Protection against an impostor.** The client verifies the daemon first: nothing is sent until the daemon proves it holds the token. A process posing as the daemon on its socket or pipe therefore receives nothing. One consequence affects old installations. A daemon from a release that predates the check fails with `daemon_unverified`, is out of reach of `mcpdo daemon stop`, and has to be ended with `pkill mcpdod` or, on Windows, Task Manager.

**Separation that is not security.** All shells share one daemon by default, which makes a connection opened in one terminal usable in another. A shell can take its own daemon and connections:

```bash
eval "$(mcpdo private)"
```

This exports `MCP_INSPECTOR_DAEMON_DIR` and `MCP_INSPECTOR_DAEMON_TOKEN`. It keeps connections apart, but it is no security boundary against other processes running under the same user.

**What the token does not cover.** It decides who can command the daemon, and it places no limit on what a server can do. A stdio server launched through `mcpdo` runs with the user's full privileges. HTTP and SSE servers execute no local code, so process isolation is unnecessary for them.